Priya maintains an internal helpdesk tool for a university. Her code takes the data that Zoom Team Chat sends to her server and uses the values directly, assuming that every field is present and well formed. She wonders whether that assumption is safe.

According to the security guidance in the Zoom plugin's team-chat skill (a partner-built Claude plugin in anthropics/knowledge-work-plugins), she should not make it. The guidance reads: "Treat webhook payloads as untrusted input; validate fields before using them." A webhook payload is the body of data that arrives with each webhook request to her endpoint. Following the advice, Priya would change the order of her handler: it first checks the fields that it depends on, and only then passes their values on to the rest of the helpdesk tool.